**Q: How do I become Admin in the Claude Console when we come in through AWS? I'm trying to get ready for EFS setup.**

Open the **Claude Platform on AWS** service page in the AWS Console, choose **Admin**, then click **Sign in**. Do this before following any link into the Claude Console, since a link opens in whichever Anthropic organization your browser is currently signed in to.

The Admin role is one of three prerequisites for Enterprise Frontier Safeguards (EFS, in beta). Your organization must also have access to EFS, and your IAM principal needs the IAM permissions for the setup. Confirm all three before you begin.